A lighting manufacturer's list of packaged Claude workflows has reached 26, and the developer has been attaching the whole list no matter who is asking. An accountant has no use for the incident-response procedure.

Role-based bundles of Agent Skills fit here. A Skill is a directory with `SKILL.md` and bundled files, and a bundle groups only the Skills relevant to one role's daily workflows, keeping each user's active set focused. Typical groupings:

- **Finance:** report generation, data validation, audit preparation
- **Sales team:** CRM operations, pipeline reporting, proposal generation
- **Engineering:** code review, deployment workflows, incident response

Focus matters because every Skill's name and description competes for attention in the system prompt, and a Claude API request supports at most 20 Skills. If one role needs more than that, the developer can consolidate narrow Skills into broader ones or route requests to different Skill sets by task type.